A consultant is writing the remotely served settings file, the bootstrap configuration, for a client's Claude Desktop rollout. She must list a plugin catalog hosted as a web file, and she has only the MDM key name `allowedPluginMarketplaces`, which is meant for plist or registry deployment.

In JSON, the list lives at `plugins.marketplaces`. In Claude Desktop v1.32352.0 (2026-08-17), where these options were beta, a `url` marketplace had this form:

```json
{
  "plugins": {
    "marketplaces": [
      {
        "source": "url",
        "url": "<string>",
        "manifestSha256": "<string>",
        "credentialKind": "<anonymous|userGit|credentialHelper|inferenceCredential>"
      }
    ]
  }
}
```

She fills `url` with the address of the hosted `marketplace.json` and `manifestSha256` with that file's SHA-256, which is required when `installationPreference` is `auto_install` or `required`. For `credentialKind` she picks one of the four values; `inferenceCredential` is for marketplaces on the inference gateway's own origin.